The chart version and three digests identify the Claude Enterprise MCP tunnel release that you verify and build on. The digests cover the Helm chart, `tunnel-gateway`, and `tunnel-client`, and each starts with `sha256:`. Copy these values from the MCP tunnel releases page, not from the registry, because older signed releases pass the signature check as well. Put them in place of the placeholders in the cosign commands and in the later `docker build` commands.